Customers of an online bookshop say the order history page crawls, and the engineer on call suspects the database code but cannot name the cause. For hunting bottlenecks, the claude-automation-recommender skill in Anthropic's claude-code-setup plugin offers the performance-analyzer template, a subagent, meaning a specialized Claude instance with its own context window and tool access. The skill recommends it for codebases with database queries (ORM usage or raw SQL), high-traffic code (API endpoints and hot paths), user reports of slowness, or complex algorithms (nested loops and recursion). The bookshop has both the queries and the complaints. The template is meant to find N+1 queries, O(n²) algorithms and memory leaks. It runs on sonnet with Read, Grep, Glob and Bash.